In the admin screen of a bike-repair chat service, a developer wants to highlight the exact message whose reasoning Claude no longer received. The service calls Claude Haiku 5.5 through the Messages API with the beta header `thinking-binding-controls-2026-08-01`, and one response lists this in its `input_transformations` array:

```json
{"type": "thinking_dropped", "path": "messages.7.content.0", "reason": "prefix_binding_mismatch"}
```

The type `thinking_dropped` means the `thinking` block was removed from the request. The `path` indexes the `messages` array as the service sent it, so the developer looks up index 7 of the outgoing request and takes content item 0. The lookup needs the request as sent, since the app's stored chat may be numbered differently. The reason here says the history before the block changed. Dropped blocks are not billed, whichever reason the entry gives.